`onSharingStatus` is the listener callback that handles `SharingStatus` values in the Windows Meeting SDK share capture example of the partner-built Zoom plugin, located in Anthropic's knowledge-work-plugins repository. On `Sharing_Other_Share_Begin` it calls the started callback with the user ID, and on `Sharing_Other_Share_End` it calls the stopped callback. `Sharing_Self_Send_Begin`, `Sharing_Self_Send_End`, `Sharing_View_Other_Sharing`, `Sharing_Pause` and `Sharing_Resume` produce a log line and nothing more.

```cpp
case Sharing_Other_Share_Begin:
    std::cout << "User " << userId << " started sharing" << std::endl;
    if (m_onStarted) m_onStarted(userId);
    break;
case Sharing_Other_Share_End:
    std::cout << "User " << userId << " stopped sharing" << std::endl;
    if (m_onStopped) m_onStopped();
    break;
```